**`io.modelcontextprotocol/subscriptionId` in MCP**

`"io.modelcontextprotocol/subscriptionId"` is a notification `_meta` key in the Model Context Protocol (MCP) 2026-07-28 that identifies the subscription stream a notification was delivered on. The server MUST include it on every notification delivered via a `subscriptions/listen` stream. Its value is the JSON-RPC ID of the `subscriptions/listen` request that opened the stream, which lets the client correlate the notification with the originating subscription. Notifications delivered outside a subscription stream, such as progress notifications for an in-flight request, do not have the key. For a stream opened by a request with ID 7, the notification params contain:

```json
{
  "_meta": {
    "io.modelcontextprotocol/subscriptionId": 7
  }
}
```